# Self-check: true or false on replacing Claude Opus 5 with Claude Fable 5.2

**1. Moving to Claude Fable 5.2 shrinks the context window.**
False. The 1M token context window and the 128k maximum output tokens of Claude Opus 5 both carry over, as does the 512-token minimum for prompt caching.

**2. The restrictions on prefill and sampling parameters are lifted.**
False. They stay in force on Claude Fable 5.2. The Messages API and tool use patterns are also the same, and mid-conversation system messages remain available.

**3. At a low effort level, Claude Fable 5.2 lets you disable thinking.**
False. That describes Claude Opus 5, which accepts `thinking: {type: "disabled"}` when effort is `high` or lower. Adaptive thinking, in which the model determines when and how much to think, is always on for Claude Fable 5.2, and the setting gets a 400 error at every effort level. Delete it and use lower effort to spend fewer tokens.

**4. Every token type costs more on Claude Fable 5.2.**
False. Input ($8 USD per million against $5 USD) and output ($40 USD against $25 USD) cost more. Prompt cache reads cost less: $0.20 USD per million on Claude Fable 5.2 and $0.50 USD on Claude Opus 5.

**5. A computer use agent on Amazon Bedrock can keep `computer_20251124`.**
True. Amazon Bedrock is the single exception. On every other platform, Claude Fable 5.2 and Claude Mythos 5.2 reject that tool with a 400 error, even though Claude Opus 5 accepts it with its beta header. On those platforms, declare `computer_toolset_20260801` and adapt the agent loop to the toolset.